RAINN, the Rape, Abuse & Incest National Network, encrypts every survivor-facing channel end to end, according to its CTO, William Bondurant. He also said that survivor conversations stay inside RAINN's own environment. Although RAINN's engineers build integrations with AI tools such as Claude Code, Bondurant told Anthropic that those conversations are never sent to the AI tools the organization builds with.